**Custom tool policies and asynchronous tools for Managed Agents in C#**

Setting a permission policy on a Managed Agents custom tool became possible in the Anthropic C# SDK on 2026-12-09, through the `permission_policy` field. From that date, Managed Agents sessions and deployments also carried `async_tools`. These came alongside broader support for asynchronous tools: tool results reported a `status`, the `wait_20261101` tool became available, and `capabilities.async_tools` was added. The release containing all of this was 13.19.0.